**How to split a multi-platform integration into specialist agents**

This procedure follows an example in Anthropic's January 23, 2026 article "Building multi-agent systems: When and how to use them."

1. **Count the tools.** The example integrates CRM, marketing automation and messaging platforms, each with 10-15 relevant API endpoints. According to Anthropic, a single agent with 40+ tools often selects wrongly, confusing similar operations across platforms, and splitting into specialists with focused toolsets and tailored prompts resolves those errors.

2. **Define the specialists.** The example has a `CRMAgent` and a `MarketingAgent`, each with its own system prompt and 8-10 domain-specific tools.

```python
class CRMAgent:
    """Handles customer relationship management operations"""
    system_prompt = """You are a CRM specialist. You manage contacts, 
    opportunities, and account records. Always verify record ownership 
    before updates and maintain data integrity across related records."""
    tools = [
        crm_get_contacts,
        crm_create_opportunity,
        # 8-10 CRM-specific tools
    ]
```

3. **Write each prompt carefully.** A specialist is only as good as its instructions, and the prompt engineering best practices that improve a single agent apply to every subagent's system prompt.

4. **Add an orchestrator**, the agent that routes requests to specialists.

```python
class OrchestratorAgent:
    """Routes requests to specialized agents"""
    def execute(self, user_request: str):
        response = client.messages.create(
            model="claude-sonnet-5-5",
            max_tokens=1024,
            system="""You coordinate platform integrations. Route requests to the appropriate specialist:
- CRM: Contact records, opportunities, accounts, sales pipeline
- Marketing: Campaigns, lead nurturing, email sequences, scoring
- Messaging: Notifications, alerts, team communication""",
            messages=[
                {"role": "user", "content": user_request}
            ],
            tools=[delegate_to_crm, delegate_to_marketing, delegate_to_messaging]
        )
        return response
```

Its system prompt lists what each specialist covers, and its three tools hand the request on.

5. **Weigh the new costs.** Anthropic warns that the orchestrator has to classify every request correctly, that misrouting leads to poor results, and that several agents mean more prompts to maintain. The approach works best when domains are clearly separable and routing decisions are unambiguous.